The RocketReach connector for Claude returns company profiles. According to its Claude marketplace listing, a profile includes seven kinds of information: description, industry, employee count, revenue, founded year, tech stack and social links. The same listing says RocketReach searches 60M companies and lets users get company data without leaving the conversation.